Viewing Zoom reports and analytics is permitted by the OAuth scope `report:read`, or by `report:read:admin` when the app needs data for all account users. Full report access is granted by `report:master`, with `report:master:admin` as the admin form. Those two scopes and their admin versions make up the Reports table in the scopes reference of the partner-built Zoom plugin for Claude, kept in the anthropics/knowledge-work-plugins GitHub repository.